# Division of labor: what you choose and what the platform supplies for agent memory

Memory stores (beta) give Claude Managed Agents sessions text documents that persist after a session ends. Consider a property management product on the Claude API, where an agent handles maintenance requests. Setting up its memory involves choices for the developer and some work that the platform does unprompted.

## The developer's part

**How memory is split.** One session can have as many as 8 stores attached, so content with different owners or access rules can sit apart. The maintenance agent gets a read-only store of repair standards that many sessions share, alongside a separate read-write store of its own.

**How stores map to the product.** A store can correspond to an end user, a team or a project, and a single agent configuration serves them all. Here, each building's team has one.

**How long each store lives.** A building's store outlasts any one session and can be archived on a schedule independent of the standards store.

## The platform's part

**Naming the directory.** The mount under `/mnt/memory/` takes a filesystem-safe form of the display name: lowercase, with one hyphen replacing each run of non-alphanumeric characters. "Demo Memory" thus becomes `/mnt/memory/demo-memory/`. When your code needs that location, read `mount_path` on the session's memory-store resource instead of assembling it. Java and PHP call the field `mountPath`, and C# and Go call it `MountPath`. Amazon Bedrock has no such directory, since its agents use memory tools that the service runs.

**Briefing the agent.** For every mount, a short note is added to the system prompt automatically. It lists the display name, the mount path, the access mode, the store's `description` and any `instructions` supplied at attachment.